**Zoho Desk on the Claude marketplace**

Zoho Desk has a listing on the Claude marketplace at claude.com/marketplace/plugins/zohodesk, where an "Add to Claude" option is offered. The software behind the listing goes by two names, the Zoho Desk MCP Server and the Zoho Desk MCP connector. The listing summarizes its purpose in one sentence: "Zoho Desk MCP Server lets AI assistants access and manage customer support data using natural language." Natural language here means ordinary wording, the kind a person uses when asking a question or giving an instruction.

Customer support data is a broad phrase, and the listing narrows it to four kinds. The connector can retrieve and manage tickets, contacts, accounts, and support activities. Both verbs apply to all four, so the connector is described as a way to look this data up and also as a way to manage it.

A separate part of the listing names the connector's tools, of which there are also four:

- ZohoMCP_executeTool
- ZohoMCP_getFeatures
- ZohoMCP_getSchema
- ZohoMCP_listTools

The two lists are the same length but name different things. One covers what the connector works on, and the other covers the tools that it provides. Every tool name begins with the prefix ZohoMCP_, and none of the four names mentions a ticket, a contact, an account, or an activity.